**What CLI does the self-hosted Claude Managed Agents server have for background workflow runs? Just the subcommands, please.**

Workflow runs are executions of agent-written scripts that start many agents (dynamic workflows, beta). You manage them with `cma-server sched -config /etc/cma-server/config.yaml` followed by one of these:

- `runs` lists the open runs, which gives you the session ID and run ID.
- `end-run <session-id> <run-id>` ends a single run.
- `end-run <session-id> --all` ends every run of that session.

Start with `runs`, since the other forms need its IDs. Run the command through `kubectl exec` on Kubernetes or `docker compose exec` on Docker Compose. Ending is final: an ended run can't be resumed, though the session's agent can still start a new one.